**`managed-mcp-hipaa.json`**

`managed-mcp-hipaa.json` is the second file in the Claude Code HIPAA settings example, published in the anthropics/claude-code GitHub repository. Its job is to turn MCP off. It is deployed under the name `managed-mcp.json` and placed beside the settings file, which is `settings-hipaa.json` deployed as `managed-settings.json`. The example gives one instruction about its contents: keep the `mcpServers` key.